**Learning from YouTube viewers' comments**

Audience research, hooks, titles, scripts, and offers can all draw on what viewers write under YouTube videos. The vidIQ plugin in the Claude plugin marketplace has a component intended for these uses. From YouTube comments it surfaces viewer phrases, questions, objections, and desired outcomes in deidentified form, and it treats transcripts as context about the creator's side. That component is `vidiq-comment-insights`.